**Wouldn't it be helpful to put `httpx2.alias_httpx()` in our shared package's `__init__.py`, so every team that imports it is ready for `anthropic` Python SDK 1.x?**

Don't do that. The call makes `import httpx` and `import httpcore` resolve to `httpx2` and `httpcore2` for the entire process, and it is meant for applications only. It should never be added to a library's import path on behalf of that library's users. It also raises `RuntimeError` if `httpx` or `httpcore` was imported earlier in the process.

In a library, edit the imports. A module that uses `httpx` only for the SDK can change one line:

```python
import httpx2 as httpx
```

A module that also calls other services with `httpx` imports both packages and moves only the SDK-bound objects to `httpx2`.